Some legal matters, from a contract question to a small business issue, call for professional expertise. For those cases, one connector in the Claude marketplace is described as sending users directly into a network of vetted attorneys, who give guidance that is timely and specific to the jurisdiction. The network belongs to LegalZoom, and the description comes from the marketplace listing for the LegalZoom connector.